**Ports 8003, 3003 and 3103 in anthropics/commerce-agents**

Port 8003 carries the API of the ACME Tickets entertainment demo in anthropics/commerce-agents, port 3003 its storefront and port 3103 its merchant portal. Which web app comes up next to the API depends on a flag: none gives the storefront, `--merchant` gives the portal, and `--all` gives the pair sharing a single API. The launcher that takes these flags is `scripts/run_demo.py`, called with the argument `entertainment`:

```bash
python scripts/run_demo.py entertainment --all          # both web apps over one API
```